**How prompt caching's latency benefit scales**

Prompt caching on the Claude API shortens time to first token, the wait before any response appears, by letting a call read an already processed prefix from cache. The saving grows with the prefix's size and with the number of calls reusing it, so longer-horizon tasks with more turns accumulate more of it. A Claude Cookbook test published November 2, 2026 ran a two-turn conversation on Haiku 5.5 at low effort with a system prompt of about 146,000 tokens. The second answer began after 1.7s without caching and 0.5s with it, as a median of five runs.